Monday morning at a public library system, the cataloguing plugin is gone for every librarian. Sunday's update was held back by an automatic check, and the repair will take two days.

If the plugin is organization-owned and in a `manual` marketplace, Claude Platform's Plugins API can return it to members before the fix exists. The served version is the one members get, and the field `served_version_id` chooses it. The developer finds an earlier version whose content scan does not withhold the plugin and sets `served_version_id` to that version.

This step has a lasting cost: it pins the plugin permanently. The corrected version will not reach librarians just by being uploaded, because a pinned plugin serves a fix only when someone chooses it. Once the fixed version's scan reads `pass` or `warn`, the developer sets `served_version_id` again, this time to the fixed version.